# Worked example: a Cowork calendar request under Inference hooks

Inference hooks, available to Claude Enterprise organizations, send governed traffic to an AI security server (an HTTPS service run by the organization or its vendor) for an allow or deny verdict. This example follows one Cowork request in which Claude calls an O365 MCP connector. The organization has both **Check prompts and tool calls** and **Validate tool calls** turned on.

**Step 1, the prompt.** A user types "Find my calendar for tomorrow". The `prompt` event, which fires once per governed inference request before inference begins, sends it for a verdict. This event needs **Check prompts and tool calls**, the default-on setting. It is one of three events, alongside `tool_call` and `file`.

**Step 2, the tool call.** Claude responds with a "Check calendar" call. The `tool_call` event fires before any tool runs. Had the response contained three calls, the server would still return one verdict for all of them. With **Validate tool calls** off, this step would pass unchecked.

**Step 3, the tool result.** The connector returns the meetings. This point is hooked as well, and the flow waits for a verdict before it continues.

**Step 4, the response.** Claude sends "Schedule for tomorrow" back to Cowork. The final response is not hooked today, so the server gives no verdict on it.

## What the server could read

Prompt and tool call frames, the payloads sent for those events, expose message text, tool calls with their results, and text extracted from attachments. If the user had attached a document or picture, its raw file bytes or raw image bytes would have been absent from these frames. System prompts are never included in them either.